**Troubleshooting OpenTelemetry in the Anthropic Java SDK**

These checks apply to Java applications that call the Claude API and trace those calls with OpenTelemetry, where each unit of work is recorded as a span.

*The earliest calls have no spans.* Look at startup order. Registration of the tracer provider, the object that creates spans, must come ahead of the first call you expect to trace. Move `buildAndRegisterGlobal()` earlier.

*The OpenTelemetry environment variables seem to have no effect.* Inspect how the client is constructed. Only a client built with `fromEnv()` consults those variables, for example `AnthropicOkHttpClient.fromEnv()` or `AnthropicOkHttpClient.builder().fromEnv()`.

*The client uses `fromEnv()`, yet a different value is in force.* Check the JVM's system properties. `anthropic.openTelemetry`, `anthropic.openTelemetryTracesContentMode` and `anthropic.openTelemetryTracesMaxContentBytes` override the environment, so a property left in a launch script can mask the variable that you just edited.

*One client produces nothing while others trace normally.* Search for the per-client switch that turns tracing off:

```java
var quietClient = AnthropicOkHttpClient.builder().fromEnv().openTelemetry(false).build();
```

*No propagator is configured.* A propagator carries trace context across a request boundary. An OpenTelemetry for Java instance constructed in code comes without one, so the builder needs this line:

```java
OpenTelemetrySdk.builder()
    .setTracerProvider(tracerProvider)
    .setPropagators(ContextPropagators.create(W3CTraceContextPropagator.getInstance()))
    .buildAndRegisterGlobal();
```